Interleaved thinking has one listed API, the Messages API, on each of three platforms: Microsoft Foundry (hosted on Azure), Microsoft Foundry (hosted on Anthropic) and Claude Models on Google Cloud (Google managed). The feature lets Claude reason between tool calls. Managed Agents is not listed for it on these three, although it is listed on the Claude API, Claude Platform on AWS and Claude Models on Google Cloud (Anthropic managed).